**Side-effect-only hooks for logging and cleanup**

Logging and cleanup are typical jobs for a group of Claude Code hooks that react to an event without any say over it, since no decision pattern exists for them. Session-related members are `Setup` and `SessionEnd`. Turn-related members are `StopFailure` and `Interrupt`. File and directory members are `FileChanged`, `CwdChanged`, and `DirectoryAdded`. The group is completed by `Notification`, `PostCompact`, and `InstructionsLoaded`.